A developer at a bicycle manufacturer has finished an HTTPS service that judges prompts against company usage rules. It runs fine, yet no traffic arrives from the company's Claude Enterprise organization, and he cannot change the organization's settings.

His service is an AI security server for Inference hooks, the Claude Enterprise feature that asks such a server for an allow or deny verdict before inference runs. It needs configuring in claude.ai by someone with the `organization:manage` permission, which only the Owner and Primary owner roles hold. Configuration involves:

1. Allowing Inference hooks for the organization.
2. Setting up and testing the AI security server.
3. Choosing what to check and how failures are handled.
4. Enforcing verdicts.

Among the choices, **Check prompts and tool calls** is on by default. Tool call events also need **Validate tool calls**, and file events need **Check files** (file checks are in beta).